**Q: I'm new to Claude for Manufacturing. When I ask it to explore a design space, what should I expect to see before it actually starts making models?**

Expect a plan with three parts. The plugin's design-space-explore skill has Claude show each parameter with its range, then the step or sampling strategy along with the reason for choosing it, and finally the resulting number of variants. The strategy can be a fixed step, a set of named values, or a sampling method. The count has to be stated as a number, not left for you to infer from the ranges. The skill's own example reads:

> *"wall_thickness 3.0 to 5.0mm in 0.5mm steps (5 values) × rib_count 2 to 4 (3 values) = 15 variants. Confirm before I generate?"*

Nothing runs until you have seen this and confirmed it.